A property-management firm has agents triaging maintenance requests. The lead developer maintains a spreadsheet of runs by hand to see which were expensive, and she struggles to picture runs in which several agents worked together.

The Console session viewer for Claude Managed Agents already holds this overview. Developers and Admins reach it through the Console sidebar under **Managed Agents**, then **Sessions**. The session list shows, for each session, its ID, name, status, agent, tokens in and out, and cost. She can narrow the list by status or by created time, and when a colleague sends her a session ID, she can search for it directly.

For the runs with cooperating agents, called multiagent sessions, the viewer has a timeline minimap. It draws one lane per thread, so she can see each thread's activity on its own lane.